# Repository access levels in Claude Tag

Claude Tag works with GitHub through its own identity, the Claude GitHub App. Each repository granted to Claude carries one of two levels: **Read and write** or **Read-only**.

The first time a repository is granted, its level is **Read and write**. An Owner or a Claude Tag admin sets the level in **Organization settings > Claude Tag**, under **Claude's access**. Two kinds of grant have no choice of level: the **Every repository in** option, which covers all repositories in an account's installation, and repositories on a registered GitHub Enterprise host. Both are always **Read and write**.

**Read-only** suits a repository that Claude should read without changing. In a channel, the Claude GitHub App can still clone such a repository and read its issues and pull requests. Pushing, opening pull requests and commenting are blocked. One setting is outside the level's reach: a one-to-one DM from a member who has connected a Claude account runs on that member's own account, so **Read-only** doesn't apply there.

Several grants can reach the same channel, and **Read-only** holds only where none of them gives write access. If a second grant that applies to the channel gives the repository at **Read and write**, or includes it through **Every repository in**, Claude can still write to it in that channel.

To see the level in effect, go to **Claude's access > Channels** and open the channel's page. Its **Claude's access** table marks a repository **Read-only** when nothing that applies to the channel gives Claude write access to it.